**Q: Finance wants a guaranteed upper bound on what a single Claude API request can spend on thinking. Which parameter gives me that?**

Use `max_tokens`. It caps the total output of a request, counting thinking and response text together, so it acts as a hard ceiling on thinking costs. The `effort` parameter can't give you that guarantee: it guides how deeply Claude thinks but doesn't promise any particular token count.

Because the reasoning and the visible answer share one limit, pick a value high enough for both. If the output reaches the cap, the response stops and reports:

```text
stop_reason: "max_tokens"
```

Check for that value to tell when a reply ended because it hit your limit.